**Q: A colleague says Anthropic's dd-meeting-prep skill caps the question list at about 20. Is she right, and why so few?**

She is right. The notes in dd-meeting-prep, a due diligence skill in the private-equity plugin of the anthropics/financial-services repository, say: "Keep the question list to 15-20 max — you won't get through more in a 60-90 min session". The reason is time, since a session lasting 60 to 90 minutes cannot cover more than that many questions. The skill's output format works within the same limit by prioritizing the list, grouping it by topic and starring the must-ask questions.